A developer advocate rehearsing a terminal demo wants to prove that her agent can use its freshly consolidated memories. Anthropic's "Agents that remember" workshop (Code with Claude 2026) does this for Claude Managed Agents in three commands of the preview `ant` CLI. `$AGENT` and `$ENV` hold the agent and environment IDs, and `$MEM_OUT` is the memory store written by a dream, the batch job that distills past transcripts. A new session is needed because stores attach only at creation.

```bash
SES_E=$(ant beta:sessions create --agent "$AGENT" --environment-id "$ENV" \
  --title "Post-dreaming recall" \
  --resource "{\"type\":\"memory_store\",\"memory_store_id\":\"$MEM_OUT\"}" \
  --format json | jq -r .id)

ant beta:sessions:events send --session-id "$SES_E" \
  --event '{"type":"user.message","content":[{"type":"text","text":"Give me a recap: which sessions have I attended, what resources do I have links for, and what follow-ups did I flag?"}]}'

ant beta:sessions:events stream --session-id "$SES_E" --max-items -1 --format pretty
```

The first command creates the session with the store mounted, the second sends a `user.message` event, and the third tails the replies.